**Q: If I launch Claude Code at the monorepo root, does every package's CLAUDE.md get loaded right away?**

No. Starting from the repository root loads only the root CLAUDE.md at launch. The files in subdirectories, such as `packages/api/CLAUDE.md` or `packages/web/CLAUDE.md`, load on demand during the session.

A root start also gives Claude access to every file in the repository, which makes it the right choice when tasks span multiple packages or subsystems. A change touching both the API and the frontend is a typical case. When the work is scoped to one package or subsystem, start from that subdirectory instead. To see what has loaded, run `/context all` and look under **Memory files**.